A game studio already connects its build-status MCP server to Claude Enterprise, deployed through Argo CD. An engineer now needs a second deployment and is tempted to save time by editing the existing Argo CD Application.

That shortcut is destructive for an MCP tunnel. Reusing the Application of a running tunnel stack (the tunnel components deployed in the cluster) replaces that stack, so the studio's working deployment would be overwritten.

The engineer should create a separate Application for the new install. Each install has a name, which comes from the earlier setup step that stores the connect token. The Application takes that install name, and its destination is set to the namespace with the same name. The existing Application stays as it is and keeps managing the running stack.